**Q: `CLAUDE_RUNNER_POOL_ID`: typo? Everything else says "environment".**

It isn't a typo. Claude Code self-hosted environments (public beta on Team and Enterprise plans), which run cloud sessions through a runner process on your infrastructure, use two words in their identifiers. A few of the environment variables passed to hooks still say `pool`, and `CLAUDE_RUNNER_POOL_ID` is one of them. The CLI flag names and env var names say `environment`, as in `--environment-secret-file`. Write each name exactly as given: read `CLAUDE_RUNNER_POOL_ID` in your hook script, and pass `--environment-secret-file` when you start `claude self-hosted-runner`.